A tracker that inserts a new row for every polled result ends up with duplicate Safety Cases. The beta Safety Cases API, in Anthropic's Compliance API, reaches slightly further back than the timestamp you send, and it returns a case again after the case closes or receives a Safety Notice (a message from Anthropic). For example, `rvc_01Hq3Zt8KpWv5NcR2yLbXs7D` can show up once as `open` and later as `closed`. The second result should overwrite the first, so look up and update each stored case by its `id`.